Lena maintains an internal dashboard that lets office managers change the add-ons on their Claude Tag setups. Whenever something fails, the dashboard shows only "Request failed (400)", and her inbox fills with questions she cannot answer from that message.

The dashboard calls Update Bundle Plugins (`POST /v1/organizations/claude_tag/bundles/{bundle_id}/plugins`), the beta Claude API method that replaces the Plugins a Bundle holds. Several failures share one HTTP status, and the specific code is the value of `error.details.error_code` in the response body. A 400 carrying `plugin_not_available` means an added Plugin is not available to the organization, while one carrying `plugin_limit_exceeded` means an addition would take the list over 200 distinct entries.

Lena reads that field and displays a matching message. She also keeps a fallback branch, because this method, like any other, can return the Claude API's general HTTP errors.